**MCP proposals that reach `final` without a conformance scenario**

A schema annotation that leaves validation unchanged, a clarification of the documentation, or a recommendation for hardening implementations introduces no observable protocol behavior in the Model Context Protocol (MCP). A Standards Track Specification Enhancement Proposal (SEP) of that kind can become `final` with no scenario or `sep-NNNN.yaml` traceability file in the conformance repository. The same holds for a proposal that changes a process surrounding MCP (a Process SEP) and for one that offers guidance with no new feature (an Informational SEP). All of these fall under the exemption from the conformance test requirement.